**Q: Is Enterprise Data Controls generally available yet, and does it come under some separate contract?**

It isn't generally available. Enterprise Data Controls is in beta on Claude Platform. It's the feature that lets an organization turn off Anthropic Human Review, the review of automated safety monitoring findings by a small Anthropic team, on Anthropic-managed storage.

It's available under the agreement that your organization has with Anthropic. Examples of that agreement are the Internal use only terms, the Commercial Terms of Service (anthropic.com/legal/commercial-terms), and the Service Specific Terms (anthropic.com/legal/service-specific-terms). To get access, an eligible enterprise organization accepts the terms shown on the Programs page in the Claude Console.